**Q: Claude in Xcode org setting changed. Where's that logged in the Compliance API?**

It shows up as a `claude_in_xcode_enabled` update. Fetch activities with the Claude Compliance API's `GET /v1/compliance/activities`, find the `ClaudeOrganizationSettingsUpdated` activities, and check each one's `updates` array for that `type`. The entry records a change to the organization setting that lets members use Claude in Xcode.

```json
{
  "type": "claude_in_xcode_enabled",
  "previous_value": true,
  "current_value": false
}
```

`previous_value` is the setting before the change and `current_value` is the setting after it; both are optional and hold a boolean or null. The enclosing activity's optional `created_at` field is a string. Results are paginated, so keep paging until `has_more` is `false`.